**Q: I'm on call for the first time and want to know whether my incident is connected to others, or whether something like it has happened before. Does the PagerDuty API help with that?**

Two endpoints cover those two questions, and both appear in the pagerduty-api skill's reference in Anthropic's claude-tag-plugins repository:

```
GET /incidents/{id}/related_incidents
GET /incidents/{id}/past_incidents
```

The first, `related_incidents`, returns related incidents that were grouped by machine learning (the reference calls them "ML-grouped"). The second, `past_incidents`, returns past similar incidents. Call `related_incidents` to see what is grouped with the incident, and `past_incidents` to look for earlier ones that resemble it.